**Q: PE associate. Sourcing and diligence commands in Claude for Financial Services?**

The private-equity plugin in Anthropic's Claude for Financial Services repository has four skills for the front end of a deal. To find targets, `/source` runs deal-sourcing, which discovers companies, checks the CRM and drafts founder outreach. For inbound material, `/screen-deal` runs deal-screening, a quick pass/fail on CIMs (Confidential Information Memorandums) and teasers.

On the diligence side, `/dd-checklist` runs dd-checklist, which produces diligence checklists by workstream. Meeting preparation uses `/dd-prep`, the command for the dd-meeting-prep skill, which prepares for management presentations and expert calls.